A silent step, for a harness monitoring Claude Fable 5.2, is a tool-calling step that contains no `text` block and no `thinking` block with text in it. The harness counts consecutive silent steps to decide when to remind the model to report. The count is meaningful only when `thinking.display` is `"updates"` (beta, `thinking-display-updates-2026-08-18` header) or `"summarized"`, since the default `"omitted"` leaves every `thinking` block empty.